**Decision Guide: Which LeanData MCP Admin Capability Fits the Task?**

The LeanData MCP, listed in the Claude marketplace, connects Claude to LeanData Orchestration and Scheduling. Its listing groups admin capabilities by purpose, and the questions below sort tasks among three of those groups. A pool here means a group of members, the reps, who are assigned work.

**Does a pool need to be built or reconfigured?** Pool setup applies. Admins can create, copy and delete pools, and five things can be edited: settings, distribution, capping, membership rules and pool managers. One of the listing's example prompts combines a copy with a configuration change: "Copy West SMB as West Mid-Market and turn on weighting."

**Is the question about something that already happened to a record?** The audit capabilities apply. An admin can have Claude explain how the record was routed or trace the record's history. When the doubt is whether a notification or a meeting took place, the admin can confirm that it happened. The matching example prompt is "Why did the jane.doe@acme.com lead go to Alex?"

**Is a rep joining, leaving or in need of different access?** BookIt user management applies. A new rep can be invited, an existing rep's product access can be changed, and a rep can be offboarded from every pool.

In short, changes to a pool's configuration fall under pool setup, questions about a record's past fall under auditing, and changes to a user's standing fall under BookIt user management.